Finding that you cannot pick the scope while creating a federation rule is expected in some places. Certain Anthropic products fix the OAuth scope themselves when a Workload Identity Federation rule originates in their own flow, and the access tokens minted under that rule carry the locked scope instead of the default `workspace:developer`. MCP tunnels is one example: a rule produced by its create-tunnel modal is scoped to `workspace:manage_tunnels`.